**The last point where a payroll error costs nothing**

Reversing a submitted direct deposit is very difficult, and the reversal itself is visible to the employee. That makes the interval after a run is prepared (staged) and before it is submitted the final place to catch a mistake for free. An owner's approval of the run sheet does not authorize Claude to close that interval. Under the payroll-prep skill of Anthropic's Small Business plugin, Claude stages the run in Gusto, reports that it is ready, and leaves the submit button to the owner.